A product manager saved a valid token for her team's tool server, yet her agent behaves as though it has no login. Comparing her settings, she sees that one address ends in `/sse` and the other in `/mcp`.

That difference is enough to break the match. In Claude Managed Agents, a vault credential's `mcp_server_url` must point at the same server as the agent's `mcp_servers[].url`, the address in the agent's list of MCP servers.

The two URLs are normalized before they are compared, so some differences are harmless: the letter case of the host, a default port and a trailing slash. Three kinds of difference do prevent a match: a different path, a different subdomain and a non-default port. Since `…/sse` and `…/mcp` are different paths, she needs the credential and the agent to use the same one.